Naming every section, flagging fields as required or optional, and stating the input type for each set of choices gives Claude a precise specification for a fillable PDF. An organizer might write that ticket type is a dropdown with prices (Single Day Pass $349, Virtual Access $199), that Vegetarian, Vegan, Gluten-Free and Other are checkboxes, and that the design needs professional colors, a branded header showing venue and dates, and a contact email. This is the pattern followed by Claude Academy's sample prompt for an interactive PDF conference registration form.